Getting the `AGENTS.md` files above the working directory into Claude Code's context takes a walk through `$.fs.ancestors`, after which every file found is returned to the engine as a `project` instruction file. An `@` import inside one of them is listed separately, following its file, and anything the engine already has, whether by the same path or the same content, is skipped. This happens when `instructionFiles` is `claude-md-or-agents-md` or `claude-md-and-agents-md`, and the code responsible is the `prompt.context` hook of the agents-md mod.